**Q: Curious what's inside Hebbia's evals for new Claude models. Is it only document Q&A?**

It covers more than that. Joe Renner, a researcher on Hebbia's applied AI team, runs each new Claude model against a battery of tests that replicate key use cases of finance knowledge workers. A claude.com article from July 2026 describes two of them. One tests question answering and citation finding over financial documents. The other goes through Hebbia's agent system, using the same tools as its chat product, on the open-ended, multi-source analysis that a customer actually does. Hebbia builds research and diligence software for financial professionals, and each new model is compared head to head with the one it would replace.